**Q: Tried adding one of our Owners as a Claude Tag channel manager and it won't let me. It says "Already has full access." Why?**

Owners can't be added because they don't need the role. A channel manager is a member of your Claude organization, on the Enterprise plan, who can set up Claude in specific Slack channels without the Owner role. An Owner can already configure every channel, so the list behind **Add managers** on the channel's page shows them as **Already has full access** and doesn't let you add them. Nothing is misconfigured, and your colleague can go ahead and configure the channel as an Owner. Use **Add managers** for people who aren't Owners.